The nightly job behind a farm-weather advisory app runs on Azure and asks Claude to turn forecasts into planting tips. Its author wants to stop storing an API key and has started a script that signs identity tokens by hand.

That script is probably unnecessary. Workload Identity Federation (WIF) authenticates workloads to the Claude API with tokens from an identity provider you already operate, and its first step is that provider issuing a JWT (a signed identity token) to the workload. On most platforms the JWT is already there. On Azure it comes from the Azure Instance Metadata Service (IMDS). Elsewhere it comes from a Kubernetes projected service-account token, the Google Cloud metadata server, or the GitHub Actions OIDC endpoint.

Inside the JWT, the `iss` claim names the provider. The `sub` claim and other claims say which particular workload is asking.